A marketing agency is closing an experiment with Claude in Slack. The office administrator wants to remove the app, but the team still uses campaign outlines that Claude posted and fears they will vanish.

Uninstalling the Claude app for Claude Tag removes it from Slack and deletes the workspace's Claude data on Anthropic's side, the same way disconnecting the workspace from the Claude console does. What Claude posted in Slack, such as messages, canvases and files, stays in Slack under the workspace's own retention settings. The outlines remain for as long as those settings keep them.

Slack Enterprise Grid has an exception. If the Grid is connected to Claude and an org-wide installation also includes the workspace, Claude keeps working there after the workspace's uninstall, and the data might not be deleted.